# One call or several? Dragging a card across a task board

An agent on the Claude API's computer use toolset (`computer_toolset_20260801`) has to move a card from one column of a desktop task board to another. The toolset offers two techniques.

**A single call.** `left_click_drag` presses at the start, drags to the end and releases:

```json
{
  "type": "tool_use",
  "id": "toolu_01Ed6j9VnA3yPw5rB8cQ2gSe",
  "name": "left_click_drag",
  "toolset_name": "computer",
  "input": {"start_coordinate": [200, 300], "coordinate": [600, 300]}
}
```

An optional `text` value adds modifier keys. Modifiers are written `shift`, `ctrl`, `alt` or `super` (Command or Windows key), or joined with `+` as in `ctrl+shift`. The click members and `scroll` take them too: `left_click` with `{"coordinate": [500, 300], "text": "shift"}` is a shift+click that extends a selection, and shift is held for that click only, unlike a key held by `hold_key`.

**A sequence.** If the card must pause over an intermediate spot, which one start point and one end point can't express, the drag is built from parts:

1. `mouse_move` to the card, which positions the cursor without clicking.
2. `left_mouse_down` with `{}`.
3. `mouse_move` to each later point.
4. `left_mouse_up` with `{}`.

Step 1 is needed because the press and release members take no input and act wherever the cursor is. The click members and `scroll` are more flexible: they use `coordinate` when present and the cursor position otherwise.

**Either way, convert the numbers.** Both endpoints are in the pixels of the full-display screenshots you returned, origin at the top left, even after a `zoom`. If you halve a 2560×1600 display to 1280×800 before sending it, the drag above runs from (400, 600) to (1200, 600) on the real screen.